What does the server need before Anthropic can call it? A developer building a greenhouse-monitoring assistant on Claude Managed Agents has a handler running over plain HTTP on port 3000, and he assumes that every kind of event will flow in once he supplies the address.

Both assumptions need fixing. A Managed Agents webhook endpoint, registered in the Console at Manage -> Webhooks, must have a URL that uses HTTPS on port 443 with a publicly resolvable hostname. Plain HTTP, another port or a private-only name does not qualify.

Subscriptions are chosen per `data.type`, the field that names the kind of event, and an endpoint receives only the types it is subscribed to. If his code has branches for `session.status_idled` and `vault_credential.refresh_failed`, he subscribes the endpoint to both. A type left out is not sent.